On a developer's own machine, PHP code for Claude Managed Agents can stay free of secrets. Credentials are placed in the environment, for example in the `ANTHROPIC_API_KEY` variable, and the Anthropic PHP SDK picks them up when the client is built. Hardcoding a key is discouraged. The form that behaves this way is the argument-free constructor:

```php
use Anthropic\Client;

$client = new Client(); // credentials resolved from the environment
```